**Channel sessions stop launching after a settings change**

After Mei tightened her runner image so that sessions stop when central settings don't load, every session coming from Claude Tag channels failed at launch.

Her company uses Claude Code self-hosted environments (public beta on Team and Enterprise plans), in which a runner executes cloud sessions on company infrastructure. The key she added, `forceRemoteSettingsRefresh`, blocks startup when the fetch of server-managed settings fails. Anthropic's API refuses that request from Claude Tag channel sessions, so with the key set they can't start.

Mei should remove the key from runners in any environment that an Owner routes Claude Tag channels to. The rules for those sessions belong in the runner image's `managed-settings.json`, which Claude Tag channel sessions still read. If she wants the key for the engineers' other sessions, she runs those in a separate environment whose image sets it.